Losing out on the terms for Enterprise Frontier Safeguards (EFS), Anthropic's beta program, doesn't necessarily cost a company the data retention exemption. Provided Legacy zero data retention (Legacy ZDR) applies, it can continue to Finish setup and get the exemption there, which permits supported Covered Models (models that require data retention) under Legacy ZDR. A company knows it is in this position when the application page in the Verification Portal displays **You're approved** together with **Set up organizations**. For EFS, the page's **Contact support** button is the way forward.